**Uploading a file and listing all videos in Zoom video management**

Two Zoom video management tasks each have a dedicated single-API permission. Uploading goes through the Upload file for video management API, which the Zoom plugin's classic OAuth scopes reference (in `anthropics/knowledge-work-plugins`) ties to `video_mgmt_file:write` and `video_mgmt_file:write:admin`. Retrieving the list of videos uses the List all videos API, and the scopes for that call are `video_mgmt_videos:read` and `video_mgmt_videos:read:admin`.